The value `"deny"` in the top-level `evaluated_permission` of a Claude Managed Agents tool-use event covers three situations:

- The server evaluated the call under the `auto` policy and found it high-risk, so `evaluation` nests `reason_code: "high_risk"`.
- The server reached no determination under `auto` and did not hold the call for approval, so `evaluation` nests `reason_code: "indeterminate"`.
- The agent named a tool that isn't enabled in the session, so the server denied the call without evaluating a policy and the event has no `evaluation` object.